Because network egress and the GitHub integration can each give cloud sessions an outbound path, check your organization's network policy before re-enabling them after a move from the Claude Code and Cowork (local mode) HIPAA configuration to the unified one on a Claude Enterprise plan. An Owner then uses Organization settings: Capabilities > Code execution for network egress, and Connectors for GitHub. To bring back a blocked connector, the Owner accepts its terms in Connectors and resets its tool permissions, handling each connector separately. The "Always allow" option for connector tools that make changes returns through Capabilities > Tool approvals.